**Q: I started Claude Code with `--safe-mode`, expecting every mod to be off, but the `/diff` pane still works. Bug?**

That's the intended behavior. Mods are plugins that change how Claude Code looks and behaves, and some of them ship as part of Claude Code. The settings and flags that stop mods you installed, such as `disableAllHooks`, `--bare`, and `--safe-mode`, leave these built-in mods running. The `/diff` pane comes from one of them, `cc-plugin-diff`.

For most built-in mods, the off switch is in `/plugin`: find the mod on the **Built-in** tab (the **Installed** tab before v2.1.333) and disable it. One you can't turn off is `cc-plugin-sec-default`, the security guard, whose order an administrator sets in managed settings.